**Using fewer tokens on search-heavy requests**

Requests that involve a lot of web searching can consume fewer tokens when irrelevant parts of the results are kept out of the context window. In the Messages API, the web search tool achieves this by having Claude execute code that sifts the results and keeps only what is relevant. The mechanism is called dynamic filtering. Claude 4.6 and later models apply it by default with `web_search_20260209` and the versions of the tool that follow it.